**An allowlist for a lab's data-plotting agent**

A biology lab's agent loads measurement files, runs a plotting command and saves the charts' summary. Its developer began by switching off unwanted abilities one at a time, and the "off" list grew longer than the "on" list.

Claude Managed Agents (beta) allows the reverse approach. In the built-in toolset `agent_toolset_20260401`, the `default_config` object sets the baseline for every tool, and per-tool `configs` entries override that baseline. Setting `default_config.enabled` to `false` starts with everything off, after which only the needed tools are enabled:

```json
{
  "type": "agent_toolset_20260401",
  "default_config": { "enabled": false },
  "configs": [
    { "name": "bash", "enabled": true },
    { "name": "read", "enabled": true },
    { "name": "write", "enabled": true }
  ]
}
```

This entry goes in the agent's `tools`. The other five tools, `edit`, `glob`, `grep`, `web_fetch` and `web_search`, remain disabled.